Three environments of a podcast-transcript search app call Claude with different credentials. After a config mix-up, nobody is sure whether staging traffic is running under the production account area. The developer's fix so far is a spreadsheet that maps key names to teams.

The answer is already in the API response. On August 11, 2026, the Claude API added the `anthropic-workspace-id` response header. Its value is the ID, prefixed with `wrkspc_`, of the workspace that the request's API key or access token resolved to. The organization's default workspace is included, so a credential that resolves there is identified too.

The developer reads `anthropic-workspace-id` from each response and writes it to the app's logs. Comparing the logged `wrkspc_` value from staging with the one from production shows whether both resolve to the same workspace.